In a large monorepo, Viktor keeps billing conventions in an instructions file inside the `billing` folder. He starts a session at the repository root, asks about billing code style, and gets an answer that shows no sign of those conventions.

The file is a subdirectory `CLAUDE.md`, and Claude Code loads those on demand instead of at session start. Until the file loads, its instructions can seem ignored. For the same reason, subdirectory `CLAUDE.md` files do not appear in the breakdown from `/context`, the command that shows what occupies the session's context window.

To load it, Viktor asks Claude to read another file in that subdirectory, for example: "Read the invoice module in the billing folder." That read brings in the folder's `CLAUDE.md`, and he can then ask his style question again.